The growing season is over, and Lena, who codes for a plant nursery, is tidying up the containers of notes that her agents kept. Her test mocks expect a DELETE request for every cleanup action, and one of the calls never matches.

Memory stores, the beta resource in the Anthropic Python SDK that memories are nested under, have two distinct methods here, and only one of them uses DELETE:

```python
deleted = client.beta.memory_stores.delete(memory_store_id)
archived = client.beta.memory_stores.archive(memory_store_id)
```

Deleting sends DELETE /v1/memory_stores/{memory_store_id} and gives back a `BetaManagedAgentsDeletedMemoryStore`. Archiving is a POST to /v1/memory_stores/{memory_store_id}/archive, and its result is a `BetaManagedAgentsMemoryStore`. Each method takes just the store's ID. Lena's mocks need one case per method, with the matching verb, path and return type.